**I've run our cloud infrastructure for years but have never linked an account with Anthropic. What are the stages? I assumed that I'd just enter an ID.**

Entering the ID is only the start. Linking a cloud account (an AWS account, Google Cloud project, or Azure subscription) in Anthropic's Verification Portal has three parts:

1. **Identify the account** that you want to link.
2. **Grant verification access** in your cloud by running the setup that the portal shows.
3. **Verify** that access in the portal.

Until verification succeeds, the attempt is saved only in your browser, so other admins see the account as not linked. If the portal says “Couldn’t verify access”, wait a minute and click **Try again**, because your cloud can take that long to apply the setup.